**Questions and answers: the Agent Skills Client Showcase**

*What is the Client Showcase?*
It is a page in the documentation for Agent Skills, the open standard. It lists agent products that support the Agent Skills format.

*Where is it?*
The address is https://agentskills.io/clients. The path ends in `/clients`, matching the word "Client" in the page title.

*What do the listed entries have in common?*
Each one is an agent product, and each one supports the Agent Skills format. Support for the format is the subject of the list.

*What options does the page show?*
Two labels appear on it: **Shuffle** and **Alphabetical**.

*A team is choosing an agent product and wants one that supports Agent Skills. Where should it start?*
The Client Showcase fits that need. The team can open https://agentskills.io/clients and compare its own candidates against the products shown there.

*Someone asks, "Does my agent product support the Agent Skills format?" What is a useful reply?*
Point them to the Client Showcase on agentskills.io and suggest that they look for their product by name among the entries.